**Decision guide: is the Fibtec DocuGen plugin suited to the job?**

Three questions settle whether the Fibtec DocuGen plugin, offered through the Claude marketplace for use in Claude Code, fits a given need.

**1. Is access to DocuGen in place?**
The plugin's marketplace listing says that DocuGen is in pilot and that access is by request. A person who has no access yet would need to request it, since the plugin's purpose is to report on that person's own DocuGen credit and sessions.

**2. Is the need to look something up?**
Checking is what the plugin is for. From Claude Code, a user can see how their DocuGen credit stands, learn the status of their documentation sessions, and read the delivery facts for those sessions. Someone who wants to know where a documentation session stands, or what its delivery facts are, has a question that the plugin covers.

**3. Is the need to make something happen?**
Here the answer is no. Fibtec DocuGen is described in its listing as read-only, a term for a tool that views information without acting on it, and the listing spells out the limit: "it cannot upload, start, spend or download." A user who wants to perform any of those four actions cannot do it through this plugin.

With access granted and a need confined to checking credit, status or delivery facts, the plugin matches the task. Uploading, starting, spending and downloading fall outside it.